A general counsel reviewing a plan to bring on a contract bookkeeper wants every legal test presented the same way so he can check each one quickly. The worker-classification skill in Anthropic's claude-for-legal repository (employment-legal plugin) gives Claude a repeatable structure for each researched test:

```
Test: [name of test, per research]
Purpose: [what this test governs — federal tax / state wage-hour / UI / etc.]
Source: [pinpoint cite to statute/regulation/case]
Currency: [verified as of date]

| Factor / prong | Intake facts | Signal / pass-fail |
```

UI means unemployment insurance. After the table, Claude states how the test weighs its factors: multi-factor balancing, a conjunctive test in which each prong must be satisfied, or a hybrid. That description must come from research, not memory. The block ends with a result of Employee-leaning, IC-leaning (independent contractor), Fails prong X, or Uncertain because of a contested prong. Claude repeats the block for each applicable test.